`"$defaults"` is an entry for Claude Code's auto mode lists, supported since version 2.1.118 (April 23, 2026). Including it in `autoMode.allow`, `autoMode.soft_deny`, or `autoMode.environment` added the user's custom rules alongside the built-in list. Without the entry, custom rules replaced the built-in list, so it was needed wherever the built-in rules should stay.

```json
"$defaults"
```